**Briefing for Teams That Use the Claude Console: Navigation Rollout**

**What changed.** Anthropic announced in its changelog that the Claude Console has new navigation. The entry lists API as the account type it concerns. The single long scrolling list of pages has been replaced by a sidebar that sorts pages into sections, with Messages and Agents among them.

**Who has it.** The new navigation is on for every Claude Console organization. That covers both kinds that Anthropic names, self-serve organizations and sales-managed organizations, so neither kind is left on the older layout.

**What needs to be enabled.** There is nothing to turn on. Members of an organization see the new layout by opening the Claude Console, and no one has to switch a setting first.

**What may look unfamiliar.** Besides being grouped, a few Console pages are renamed or merged. A page that a teammate remembers from the old list may therefore carry a different name, or may have been combined with another page. Internal notes that send people to a Console page by its old name, or by its position in the long list, are worth checking against the current sidebar, because the pages now sit inside sections and a few of the names have changed.